**Q: Paths in a Claude Code `plugin.json`: relative to what? And what file does `types` expect?**

They are relative to the plugin root, which is the directory that contains `.claude-plugin/`, and not to the `.claude-plugin/` folder where the manifest sits. A path is written as a string, for example `"./custom/commands"`.

The `types` field takes a single path of that kind. It points to a `.d.ts` file that declares the `$.state` values and `$` nouns of a mod, so it matters when your plugin involves a mod. In this example the file name is your own choice:

```json
{
  "name": "deploy-tools",
  "types": "./mod-types.d.ts"
}
```